**Q: Reviewing our repo again and again is tedious. Can a Claude agent do it on a timer without repeating the full review every run?**

That is the job of "Build a Scheduled Repository Reviewer", a standalone recipe in the `claude_agent_sdk` folder of anthropics/claude-cookbooks. It builds a read-only review agent with the Claude Agent SDK that reviews a repository on a schedule. The agent resumes its session between runs, so it performs one full baseline review and then short follow-ups. In the notebook, `scheduled_repository_reviewer/scheduled_repository_reviewer.ipynb`, you run the first two cycles by hand. It ends by putting the reviewer on a schedule with the companion script `scheduled_review.py`.